# Troubleshooting: Claude Code isn't getting the one-hour cache through a gateway or Bedrock

**Symptom.** The first turn after a break is slow, as if the prompt cache had expired early, or cache token counts never rise above zero.

**Measure first.** The TTL (time to live) of the main conversation's cache writes is visible in JSON output:

```bash
claude -p "hello" --output-format json
```

In `usage.cache_creation`, five-minute writes are counted in `ephemeral_5m_input_tokens` and one-hour writes in `ephemeral_1h_input_tokens`.

**Cause: the hour was never requested.** With an API key or a cloud provider, set `promptCacheTtl` to `1h` (Claude Code v2.1.242 or later). That covers the main conversation only. Subagents and other outside requests stay on five minutes until their bucket gets a TTL too.

**Cause: an LLM gateway alters a header.** If traffic goes through a gateway configured with `ANTHROPIC_BASE_URL`, part of the one-hour request is carried in the `anthropic-beta` header. Configure the gateway to forward that header unchanged.

**Cause: the Claude apps gateway policy.** On the Claude apps gateway, the fix belongs to your administrator, who can request the one-hour TTL in a gateway policy.

**Cause: the model on Amazon Bedrock.** Three things differ from model to model on Bedrock: whether prompt caching is supported, the minimum prefix length that can be cached, and whether the one-hour TTL is available. When cache token counts remain at zero, look up the supported models, regions, and limits in the prompt caching pages of the Amazon Bedrock documentation.